**Two groups of platforms, four header names**

Four beta header values are associated with fallback credit, the Messages API beta that reduces the bill for retrying a refused request on another Claude model. They form two families. One is named after the feature: `fallback-credit-2026-07-01` and `fallback-credit-2026-06-01`. The other consists of `server-side-fallback-2026-07-01` and `server-side-fallback-2026-06-01`. A request needs one accepted value, and what counts as accepted depends on the platform.

The first group of platforms is the permissive one. The Claude API, Claude Platform on AWS, Claude Models on Google Cloud (Anthropic managed) and Microsoft Foundry let any of the four values satisfy the requirement.

The second group is narrower. Amazon Bedrock, Amazon Bedrock (bedrock-runtime) and Claude Models on Google Cloud (Google managed) call for `fallback-credit-2026-07-01` or `fallback-credit-2026-06-01`, and the `server-side-fallback` family is absent from their options. On these same platforms the credit token is bound to the caller identity, since there are no workspaces.

Google Cloud shows that the dividing line runs between offerings and can split a single cloud. Its Anthropic managed offering belongs to the first group and its Google managed offering to the second. An application that sends `server-side-fallback-2026-06-01` meets the fallback credit requirement on the former, but is using an unlisted value on the latter.

The overlap between the groups is the `fallback-credit` family. Either of its two values is accepted on all the platforms named above, so code that sends `fallback-credit-2026-07-01` on both the first request and the retry needs no per-platform branch for the header. Model support still varies by platform and is a separate check.